Porting a cached workload from the first-party Claude API to Claude Fable 5.2 or Claude Mythos 5.2 on Amazon Bedrock can break the request if caching was set up the automatic way. Those models run on Bedrock's `bedrock-runtime` endpoint, which rejects a top-level `cache_control` with status 400, even though automatic prompt caching is GA on Bedrock in general. The fix is to remove the top-level setting and switch to explicit cache breakpoints.